**Six steps for an agent that runs a workflow**

Six steps take a coordinating agent from start to finish. It first understands the whole workflow and its dependencies (Plan) and sets up prerequisites (Prepare). It then works through phases that each state the task and the tools used (Execute Phases), tracking progress and handling failures (Monitor). Finally it confirms successful completion (Verify) and gives a comprehensive summary (Report). This sequence is the process that plugin-dev, the toolkit for building Claude Code plugins, writes into the Orchestration Agents template of its `system-prompt-design.md` guide.